A Go microservice turns parking-meter fault reports into tidy repair tickets. It has always told the model to skip reasoning for speed, and the team is about to point it at Claude Sonnet 5.6.

That instruction has to go. Adaptive thinking is always on for Claude Sonnet 5.6, and a thinking type of `"disabled"` or `"between_tools"` gets a 400 error whatever the effort level. Migration takes two changes: remove the `thinking` field (`Thinking` in Go and C#), and start at `low` effort, since effort is now the main control for how much the model thinks. The same request in Python:

```python
response = client.messages.create(
    model="claude-sonnet-5-6",
    max_tokens=4096,
    messages=[{"role": "user", "content": "Write a repair ticket: meter 114 rejects coins"}],
    output_config={"effort": "low"},
)
```

Thinking counts toward `max_tokens` (`MaxTokens` in Go), so the limit needs room for it.